**Why does one pinned model show a tidy name in Claude Code's picker while another shows a long ARN?**

It comes down to whether Claude Code recognizes the ID you pinned on your third-party provider. A recognized ID is the exact ID of a model Claude Code knows, such as its Anthropic API ID or your provider's or gateway's form of it, with or without the `[1m]` suffix. Pin `us.anthropic.claude-sonnet-4-5-20250929-v1:0` and the `/model` row reads `Sonnet 4.5`, with the pinned ID included in its default description.

Any other ID appears raw by default. That covers application inference profile ARNs and model versions Claude Code doesn't know, unless a `modelOverrides` entry maps a model to that ID. Microsoft Foundry is the exception: pinned IDs are never recognized there, mapped or not.